The Reader role on the subscription is what Anthropic receives when you run the Verification Portal's setup for linking Microsoft Azure. It can view the subscription's resources and settings, plus some data such as logs. On Google Cloud, the setup grants read-only access to the project's basic details and its IAM policy. On AWS, it grants a role named `AnthropicVerification`, which is permitted only to read its own definition.